**Files API: the exception to the no-deletion rule for images**

The Files API, which returns a reusable `file_id` for an uploaded file, is the one route by which an image given to Claude can later be deleted. Images uploaded through it can be removed there. Images uploaded to Claude by other means cannot be deleted by the user. Separately, Anthropic does not use uploaded images to train models.